lead-triage is a skill in the Claude Small Business plugin that scores leads on engagement, fit and urgency, then writes a call card with talking points for the top ones. The /call-list command runs lead-triage to pick the top leads to call today, with a card for each. Both list the same default tools: Apollo, Clay, Gmail, Google Calendar and HubSpot. The plugin requires a Pro, Max, Ultra, Team or Enterprise plan.